An office manager likes the idea of describing a trip in a chat, but worries that a stray message could trigger a purchase she did not intend. She wants to know exactly what step commits her to a booking.

In the LetsFG plugin for Claude, the commitment happens by e-mail. LetsFG sends one e-mail, and the user presses Approve in it. A LetsFG booking agent then buys the ticket or the room in the user's name and sends the confirmation. LetsFG states that nothing is booked without that Approve click in an e-mail from LetsFG. The manager can discuss options with Claude as long as she likes, and the purchase waits until she opens the e-mail and approves it.